The system-design skill is one of the skills in the Engineering plugin, which Anthropic publishes in its GitHub repository anthropics/knowledge-work-plugins. Its definition is the file `engineering/skills/system-design/SKILL.md`. The skill helps design systems, services and architectures, and it helps evaluate architectural decisions. The Engineering plugin that contains it is primarily designed for Cowork, Anthropic's agentic desktop application, though it also works in Claude Code.